Testing on his own Windows laptop, a systems administrator writes the agency's Claude Code configuration into the registry under his user account. Claude Code still offers claude.ai and Claude Console sign-in.

The cause is the registry location. A value under `HKEY_CURRENT_USER` does not turn on gateway sign-in, the **Cloud gateway** screen that connects Claude Code (early access) to Claude for Government. These managed settings must sit at machine level, in one of two places:

```text
File:   C:\Program Files\ClaudeCode\managed-settings.json
Policy: HKLM\SOFTWARE\Policies\ClaudeCode
```

For the policy route, he creates a `REG_SZ` value named `Settings` under that key and stores the whole JSON document in it, rather than one value per setting. In a `.reg` file, the key is written `[HKEY_LOCAL_MACHINE\SOFTWARE\Policies\ClaudeCode]` and the quotation marks inside the JSON are escaped with backslashes. He uses one location for the device, then exits and restarts Claude Code.